**Reading through `config.py` in Anthropic's Claude support bot, I can't find "You are Eva" inside `TASK_SPECIFIC_INSTRUCTIONS`. Did it get dropped by mistake?**

Nothing was dropped. That text lives in `IDENTITY`, the Python string that gives Claude its role as Eva, Acme Insurance's assistant, and it serves as the system prompt. The combined string joins only the static context, the examples, and the guardrails:

```python
TASK_SPECIFIC_INSTRUCTIONS = " ".join(
    [
        STATIC_GREETINGS_AND_GENERAL,
        STATIC_CAR_INSURANCE,
        STATIC_ELECTRIC_CAR_INSURANCE,
        EXAMPLES,
        ADDITIONAL_GUARDRAILS,
    ]
)
```

The split matches a tip in Anthropic's customer support agent guide, whose example runs on Claude Opus 5.6 (`claude-opus-5-6`): write the bulk of the prompt content inside the first `User` turn, with role prompting as the only exception. `IDENTITY` is that role prompt, so you don't need to add it to the list.